`external_key.failed`, `external_key.recovered` and `external_storage.failed` are three of the seven event types that can be delivered to an organization webhook endpoint, a beta feature of the Claude API. To learn which types a given endpoint receives, call `GET /v1/organizations/webhooks` with the header `anthropic-beta: webhooks-2026-10-07`, find the endpoint in `data`, and read its `enabled_events` field, an array holding those event type names.